**Q: I saw something called Resend in the Claude marketplace. What is it?**

Resend is an email service that is listed as a connector in the Claude marketplace, where its page carries an "Add to Claude" link. The company describes itself as "Email for developers" and presents its product as a way to deliver both transactional and marketing emails at scale. Resend also pitches itself as "the best way to reach humans instead of spam folders," which is Resend's own claim about its service. The connector takes the form of an MCP server, and according to Resend's listing it gives an AI agent access to the Resend platform so that email can be managed in natural language.